A yoga studio streams classes through a Zoom meeting embedded in its website. The owner, Amara, wants students to see instructors sharply on any device, and asks her freelance developer whether instructors can also broadcast that quality from a browser.

The browser support matrix in the zoom-meeting-sdk-web skill (from the partner-built Zoom plugin in anthropics/knowledge-work-plugins) treats the two directions separately. In the Zoom Meeting SDK for Web, receiving 720p video works on Chrome, Firefox, Safari, Edge, iOS and Android. Sending 720p works on the same six platforms, but it requires SharedArrayBuffer, a browser feature that the page turns on with two HTTP headers: `Cross-Origin-Opener-Policy: same-origin` and `Cross-Origin-Embedder-Policy: require-corp`.

For the instructors' page, the developer adds those headers and confirms the result in the browser:

```javascript
if (typeof SharedArrayBuffer === 'function') {
  console.log('SharedArrayBuffer enabled!');
} else {
  console.warn('HD features will be limited');
}
```